The Zoom Phone 5-Minute Preflight Runbook is a checklist stored as `RUNBOOK.md` in the phone skill of the Zoom plugin, a partner-built Claude plugin in Anthropic's knowledge-work-plugins GitHub repository. Its instruction is "Use this before deep debugging." The runbook has seven numbered steps: product prerequisites, app and OAuth, integration surface, event/data correlation, migration posture, security controls, and a fast decision tree. The first six steps list conditions to confirm in a Zoom Phone integration, and the seventh links observed symptoms to likely causes.